**Current signing key for the Access Transparency log? Need the fingerprint to pin.**

The current key for Anthropic's Access Transparency log (beta, read through the Claude Compliance API) is an ECDSA key that has signed since 2026-08-17:

- Algorithm: `ecdsa_p256_sha256`
- Key hash: `1dff5fe4`
- SHA-256 fingerprint: `1dff5fe420d49743fe444a04fc17f818eea856699dec2ebbc24df15602c74a58`

Pin the full 64-digit fingerprint. The key hash is only the fingerprint's first 4 bytes. It is a selector that matches a key to a signature line on a checkpoint (the log's signed statement of its size and root hash), and it is not an identity.